`anthropic.StopReasonToolUse` is a `StopReason` constant in the Anthropic Go SDK. A manual tool-use loop, one that calls `client.Messages.New` repeatedly and executes tools itself, compares `resp.StopReason` with this constant to decide whether to end. Tools run only when the two are equal. A `pause_turn` stop from a server-side tool is handled earlier in the loop by re-sending the request.

```go
if resp.StopReason != anthropic.StopReasonToolUse {
    break
}
```